"Was the autumn promotion any good?" a bookshop manager types into the assistant his staff use, without saying what the promotion was supposed to achieve. The marketing-campaigns skill of the merchant agent in Anthropic's commerce-agents repository gives Claude two instructions for such a question.

The first concerns where the numbers come from. Claude is to take the campaign's spend, revenue, return and status from the tool `get_campaign_performance`, fetched in the current conversation. The second concerns the yardstick. Those figures are read against the goal that the operator, the staff member working with the agent, has stated. When no goal has been stated, as here, the skill tells Claude to ask what the campaign was for before calling it good or bad. The manager can expect a question about the promotion's purpose before he gets a verdict.